**Q: Timesheets arrive in different shapes. What format does payroll-prep put them in?**

The payroll-prep skill in Anthropic's small-business plugin normalizes timesheet data into one row per person per day. This applies whether the hours came from Gusto, QuickBooks Payroll, an uploaded spreadsheet or CSV, or a photographed paper timesheet. Each row holds the date, the in time, the out time, the break, regular hours, overtime hours and PTO (paid time off). The row has one conditional field as well: the job or class, which is included if the business tracks labor to jobs.